An application that outgrows its allowed traffic on Claude Models on Google Cloud (Google managed) needs a quota increase, and Google Cloud is the party to ask. Both the quotas and the rate limits of this offering sit under Google Cloud's management. The procedure for requesting more is explained on a Google Cloud page called "Quotas for Anthropic Claude models".